**When organization events stop arriving**

If Anthropic's organization events no longer reach your server, consider whether the server began answering with a `3xx` redirect, whether its domain now points to an IP address that is not public, or whether it has been failing delivery after delivery. Each of these leads Anthropic to turn off the endpoint. Whatever events occur in that period are skipped for good, even after the endpoint is enabled again. In organization webhooks (beta, Claude API), this is automatic disabling, visible in the endpoint's `state` and `disabled_reason` fields.